**Where each signal lives: a lookup table for workflow run monitoring**

A monitor for Claude Managed Agents (beta) has to gather information from several places once the agent starts a dynamic workflow run, a job carried out in phases by its own threads. The primary thread is the session-level event stream.

| You need | Look here | Not here |
|---|---|---|
| A run thread's custom tool call, tool confirmation, or sandbox tool call on a self-hosted sandbox | The primary thread's stream, in `agent.tool_use`, `agent.mcp_tool_use` or `agent.custom_tool_use` | A `requires_action` idle, which isn't sent while the run's other threads work and the session stays `running` |
| Which thread made the call | The event's `session_thread_id` | |
| What to send with the answer | The `tool_use_id` or `custom_tool_use_id` alone | |
| A run's usage | The `usage` that each of its threads reports | Run events, which carry no usage figures |
| Whether the budget paused a run | The session's `stop_reason` of `budget_reached` | `workflow_run.status_idle`, which names neither the budget nor your interrupt |
| The same, while the session reports `requires_action` | A thread's `session.thread_status_idle` with `stop_reason` `budget_reached`, or `usage.list_cost` compared with the budget | |
| How open runs ended after an accepted archive | The session's listed events | The stream |

Three notes complete the table. A run's model requests are included in the session's usage and count against its budget. An accepted archive gives each still-open run `result.type: "stopped"`, and both its `workflow_run.status_ended` and the `phase_ended` of an unfinished phase must be read from the event list. An accepted delete has no row, because no `workflow_run` event reports the end of its runs.

In the Python SDK, the session's threads are listed like this:

```python
client.beta.sessions.threads.list(session_id)
```